An `org:admin` access token works for organization webhook management (Claude API beta) under two conditions. If the token is scoped to a workspace other than the organization's default workspace, it can't make any endpoint management request. Otherwise, the account's organization role sets which requests it can make, and the same role limit applies to a personal key or service account key scoped to the organization. An Admin API key is the credential that can make every one of these requests.